Carla, who manages a small web shop, texted "approve it" to the bot her developer set up. When she got home an hour later, the approval dialog was still open in the Claude Code terminal.

The bot is a Claude Code channel, an MCP server that uses permission relay to forward tool approval prompts to chat. Its inbound handler recognizes verdicts with a regex:

```ts
/^\s*(y|yes|n|no)\s+([a-km-z]{5})\s*$/i
```

A reply in the wrong format, such as `approve it` or a bare `yes` without an ID, doesn't match. The text falls through as a normal message to Claude, and the local terminal dialog stays open. Carla needs to send the verdict word plus the five-letter request ID shown in the prompt, like `yes abcde` or `no abcde`, or answer in the terminal. Channels are in research preview, and Team and Enterprise organizations must explicitly enable them.